What does this line in a subtitle translation tool's log mean?

`cannot be redeemed from a sandbox with restricted network access; retry without it`

The tool is built on Claude Managed Agents (beta, header `managed-agents-2026-04-01`), and its helper code sends Messages API requests from a cloud sandbox with `limited` networking. A 400 error that includes this text means one of those requests tried to redeem a fallback credit from inside the sandbox. The developer can move the call out of the sandbox or retry without the credit.

Best-effort mode is the exception. In that mode the API does not send this 400, so the line never reaches the log, and a retry with no appended assistant message runs at the normal price.